The applicable endpoints for the data handling terms of Claude Managed Agents, which is in beta on the Claude API and Claude Platform on AWS, are these three:

- `/v1/agents`
- `/v1/sessions`
- `/v1/environments`

None of them is HIPAA eligible. Zero data retention (ZDR) does not apply to them either, with one exception: self-hosted Managed Agents under Legacy ZDR.